**Keeping a user informed through a long refactor**

During a long refactor, a user benefits from hearing the approach up front and getting a note when the agent changes course or starts a slow job. Claude Opus 5.6 can begin calling tools in agentic coding without stating a plan, so an application calling the Claude API asks for this behavior in its system prompt, with text that requests progress updates:

```text
Before you start, tell the user in a sentence or two what you plan to do. While you work, give the user a short update alongside your next tool call whenever you start a major new part of the work, change your plan, or launch something slow.
```